Type errors that linger in a newly created TypeScript project for the Claude Agent SDK have two suggested checks: whether the installed SDK is the latest version, and whether `tsconfig.json` (TypeScript's configuration file) lines up with the SDK's requirements. A type check has already happened by this stage, because the scaffolding command performs one automatically:

```bash
/new-sdk-app my-project-name
```

That command and this advice come from the README of the Agent SDK Development Plugin, whose folder is agent-sdk-dev in Anthropic's claude-plugins-official repository on GitHub.